Sending a heartbeat for work in an environment is a POST to the work's `/heartbeat` path, and Anthropic's TypeScript SDK gives the reply a dedicated type, `BetaSelfHostedWorkHeartbeatResponse`. Although the URL includes the environment ID, the positional argument in code is the work ID. The beta method for this request is `client.beta.environments.work.heartbeat`.

```ts
// POST /v1/environments/{environment_id}/work/{work_id}/heartbeat
client.beta.environments.work.heartbeat(workID, { ...params })
```